`retrieveMetadata`, `delete` and `download` on `client.files` share one calling shape in the Anthropic TypeScript SDK: each receives the Claude Files API file ID as a string in a positional argument. The methods read metadata, remove the file and fetch content respectively, and they run without a beta header on SDK 0.119.0 or later.

```typescript
await client.files.retrieveMetadata("file_011CNha8iCJcU1wXNR6q4V8w");
await client.files.download("file_011CNha8iCJcU1wXNR6q4V8w");
await client.files.delete("file_011CNha8iCJcU1wXNR6q4V8w");
```